# Questions and Answers: LinkedIn, Threads and Tools in Windsor.ai for Social Media

**What is Windsor.ai for Social Media?**
It is a connector in the Claude marketplace that analyzes and posts organic social content.

**What can it post to LinkedIn?**
On LinkedIn Pages it publishes text, link and image posts, and it uploads images.

**What can it post to Threads?**
Text and image posts are supported on Threads, and so are replies.

**Which figures come back for those two platforms?**
LinkedIn Pages shares a report list with Facebook Pages: impressions, reactions or likes, comments, shares and follower growth. Threads reports cover post views, likes, replies, reposts and quotes.

**How does that compare with TikTok?**
For TikTok the connector reports views, likes, comments, shares and follower changes.

**Do LinkedIn, Threads or the other platforms back the product?**
No. The listing states: "Windsor.ai is independent and not affiliated with or endorsed by connected platforms."

**Which tools does the connector expose?**
There are 18, shown here in alphabetical order:

```
contact_windsor
create_custom_field
create_destination_task
execute_action
get_connector_authorization_url
get_connector_connect_info
get_connectors
get_current_user
get_custom_fields
get_data
get_destination_setup_info
get_destination_tasks
get_destinations
get_fields
get_options
get_subscription_url
get_windsor_login_url
list_actions
```

**Is any tool named for LinkedIn or Threads?**
No tool name mentions a specific social platform.